Jackie Bow, technical lead of Anthropic's Detection Platform Engineering team, said that a human can look at only so many alerts in a day before the detail of their review starts to drop off. She also said of her team, "We can't scale to meet the needs of Anthropic without augmenting with something like Claude." Bow called the present "the golden age of the security engineer," explaining that she can finally build the tools she always wished she had.